Showing Claude a slow tool's new output while the tool keeps running exposes two gaps in Anthropic's Python async tool loop for the Claude Messages API. Its collection code reacts only when a call completes and ignores output along the way. Its results helper has no means of separating the first running result of a call from later interim results, since their `status` matches; something else must mark the difference. A skipped interim result is not thrown away: its output is retained and the loop makes no request. These interim results are called progress updates.